Ravi consults for several small companies and wants his personal working style to follow his agent into every client folder, without committing anything to their repositories.

The `"user"` setting source of the Claude Agent SDK fits, because it reads from his home directory and not from the project. From `~/.claude/` it loads the user `settings.json`, the user CLAUDE.md instructions, and the rule files matching `~/.claude/rules/*.md`. Skills come from `~/.claude/skills/`, commands from `~/.claude/commands/`, and subagents from `~/.claude/agents/`.

Ravi puts his files in those locations and opts in to the source in Python:

```python
options=ClaudeAgentOptions(
    setting_sources=["user"],
    allowed_tools=["Read", "Edit", "Bash"],
)
```

TypeScript spells the option `settingSources: ["user"]`. A list with only `"user"` leaves out project and local settings, so he adds `"project"` when the client's conventions should load too.